**Accuracy rules in the marketing-monday growth brief**

The marketing-monday skill, part of Anthropic's Small Business plugin, produces a weekly growth briefing for a business owner. Several of its instructions to Claude concern what the brief may claim, and each comes with a reason.

Invention is ruled out first. Claude is told not to make up attribution, meaning credit for a result assigned to a channel or campaign, and not to make up a competitor move. The skill's reason is that both kinds of claim get repeated to other people.

Forecast value from a CRM, the system that tracks leads and deals, must not be reported as revenue. The skill puts the principle this way: "Deal values are hopes; invoices are facts."

QuickBooks has a specific trap. Expenses and margin should not be read from the QuickBooks P&L (profit and loss) summary, because its `totalExpenses` field can be zero even when real expense rows exist. Claude is told to total the rows or `monthlyBreakdown` instead. The plugin documents this as Trap 2 in `shared/quickbooks-report-traps.md`.

Missing data has to be visible. If a connector, the link to an outside tool, fails during a run, Claude is to name it in the brief's sources line and carry on. In the skill's words, "A named gap is information; a silent one looks like good news."

Volume is limited as well. A quiet week is not to be padded, since reporting "Nothing material changed" protects the credibility of the week in which something did change. The recommended actions may not exceed three, on the grounds that four is a to-do list nobody works.